A revenue operations lead at a software company wants her reps to get help from Claude across the whole sales cycle, and she wonders whether a plugin already exists for the signal platform her team uses. One does: the Common Room plugin, a partner-built plugin kept in Anthropic's knowledge-work-plugins repository on GitHub, in the folder `partner-built/common-room`.

It provides go-to-market (GTM) workflows powered by Common Room. They cover account research, contact research, call prep and follow-up, personalized outreach, prospecting, account and champion watchlists, contact actions, manager reporting, ROI attribution and weekly briefings. That range includes work for individual reps, such as outreach, and work for leaders, such as manager reporting. The repository describes its plugins as built for Claude Cowork and also compatible with Claude Code.